**`pagination.Page` and `pagination.PageCursor` in Anthropic's Go SDK**

`pagination.Page` and `pagination.PageCursor` are two page types that list methods return in Anthropic's Go SDK. `*pagination.Page[...]` comes from the beta methods `client.Beta.Models.List` and `client.Beta.Messages.Batches.List`. `*pagination.PageCursor[...]` comes from the beta method `client.Beta.Agents.List`, and also from the organization list methods for telemetry destinations, the workspaces of a telemetry destination, and Academy enrollments.

```go
// *pagination.Page[anthropic.BetaModelInfo]
models, err := client.Beta.Models.List(ctx, anthropic.BetaModelListParams{})
// *pagination.PageCursor[anthropic.BetaManagedAgentsAgent]
agents, err := client.Beta.Agents.List(ctx, anthropic.BetaAgentListParams{})
```